**`session_id`, `agentId` and `resume` in the Claude Agent SDK**

`session_id`, `agentId` and `resume` are the three pieces of programmatically resuming a subagent. First, extract `session_id` from the messages of the first query. Second, parse `agentId` from the text of the Agent tool result. Third, start another query that passes the session ID through the `resume` option and mentions the agent ID in its prompt. TypeScript writes the option as `resume: sessionId`.

```typescript
for await (const message of query({
  prompt: `Resume agent ${agentId} and list the top 3 most complex endpoints`,
  options: { allowedTools: ["Read", "Grep", "Glob", "Agent"], agents, resume: sessionId }
})) {
  if ("result" in message) console.log(message.result);
}
```